The OEE reference of the daily-production-report skill, part of the Claude for Manufacturing plugin, includes a check that composite OEE lies within 0–100%. The composite is the product of three components:

```
OEE = Availability × Performance × Quality
```

Because the composite follows from those components, the reference reads a composite outside the range as a sign that one of the three is wrong. The check is one of five that the skill runs before reporting OEE.